An indie developer's dungeon-master app requests quick narration from Claude and lets the API hand declined scenes to a second model. Her cost spreadsheet assumes every handoff is charged at the ordinary speed, and she wants to confirm that.

The assumption can be wrong. In server-side fallback, where the Claude API retries a refused request on another model, an attempt runs at fast speed, and is billed that way, when two things are true: the request sets `speed: "fast"`, and you have fast mode on the fallback model. If either is missing, the attempt runs at standard speed. It also runs at standard speed when that model's fast mode rate limit has been reached.

All of this holds only while the fallback entry has no `speed` of its own. Putting `"standard"` on the entry overrides the request and makes her spreadsheet's assumption true.